Tracing what agents wrote to a Claude Managed Agents memory store on Amazon Bedrock works at three levels in the beta List Memory Versions endpoint. For everything that an agent of one session wrote, the filter is `session_id`. For the writes of the agent in one thread, it is `session_thread_id`. For the single version produced by one tool call, the ID of that call's `agent.tool_use` event goes in `tool_use_id`; a version comes back only if the call actually appended one.

```http
GET /anthropic/v1/memory_stores/{memory_store_id}/memory_versions?tool_use_id=sevt_011CZkZHLu7fYzm1hXNPeRjv
```